Without `mcp.allowed_hostnames` (environment variable `CMA_MCP__ALLOWED_HOSTNAMES`), a self-hosted Claude Managed Agents server connects to no MCP server at all. The setting is the list of exact hostnames it may connect to. A host can appear in one of two styles: alone, such as `mcp.example.com`, which allows every port, or as `host:port` entries, one for each port. Mixing both styles for the same host prevents the server from starting.